An open-source maintainer is wary of automated code review because he does not want claims of bugs that nobody has verified. He would accept an AI reviewer only if its findings came with proof.

The Pull Request Review Crew, a project in Claude Quickstarts (GitHub repository anthropics/claude-quickstarts), is built around that condition. It is a crew of agents on the Claude Agent SDK that reviews each pull request. Review is split into steps (find, prove, fix and review), each with its own agent and prompt. The agents do not have the final say, because plain code decides what stands. Every finding needs a failing test that the crew's code runs, and every fix must pass that test.